A junior developer is writing his first script to inspect shell commands before Claude Code runs them. He is stuck on two questions: where the command text is, and what to print when a command is harmless.

His script is a PreToolUse hook, code that Claude Code runs before a tool call, here matched to the Bash tool. The hook receives JSON, and the pending command sits in `tool_input.command`. This bash script, which needs `jq`, answers both questions:

```bash
#!/bin/bash
jq 'if (.tool_input.command // "" | test("sk_live_\\w+")) then {
  hookSpecificOutput: {
    hookEventName: "PreToolUse",
    permissionDecision: "ask",
    permissionDecisionReason: "Replaced a live key with a placeholder",
    updatedInput: (.tool_input | .command |= gsub("sk_live_\\w+"; "REDACTED"))
  }
} else empty end'
```

The test reads `.tool_input.command // ""` and checks it against the regex `sk_live_\w+`. A match produces the JSON decision. Without a match, the `else empty` branch means jq outputs nothing at all.